Before deciding how subtitle translations will be scored, a developer at a small film distributor starts hiring translators to write one perfect version of each line. The app uses Claude, and the test template has a field named `expected` that seems to demand such an answer.

The `/claude-api build-eval` workflow takes these steps in the opposite order. The grading method is chosen first, and the shape of `expected` follows from it. Most eval cases carry `expected` alongside the input, but it does not always hold a ground-truth answer. If the team picks pairwise comparison, where a judge model chooses the better of two outputs, the field holds the baseline response to compare against. With a pointwise rubric, where a judge scores a single output, it might hold that case's rubric text. Neither method calls for a perfect translation.